**Q: Can Claude Code go from a ticket in our issue tracker straight to a pull request? Does it need any setup?**

It can, with one prerequisite: your issue tracker must be added as a claude.ai connector or as an MCP server. Either option is acceptable. Once the tracker is connected, describe the ticket and ask for the pull request:

```text
find the ticket about the login timeout in our issue tracker and open a PR that implements it
```

The example identifies the ticket by its subject, the login timeout, and asks Claude Code to find it and open a PR that implements it. Change the subject to match your own ticket, and set up the connector or MCP server before sending the prompt.